**Claude Files API: the five operations**

The Claude Files API is rooted at `/v1/files` and offers five operations.

| Operation | Request |
| --- | --- |
| UploadFile | `POST /v1/files` |
| ListFiles | `GET /v1/files` |
| GetFile | `GET /v1/files/{file_id}` |
| DownloadFile | `GET /v1/files/{file_id}/content` |
| DeleteFile | `DELETE /v1/files/{file_id}` |

UploadFile and ListFiles share the collection path and differ only in HTTP method. The other three address a single file through its `file_id`. The Files API is out of beta, so it needs no beta header, though an API key and an `anthropic-version` header are still required.